Stock screening and idea sourcing in Claude for Financial Services start from `/screen`, which belongs to the idea-generation skill. Upcoming catalysts across a coverage list are tracked with `/catalysts` (catalyst-calendar), and investment theses are kept current with `/thesis` (thesis-tracker). An industry landscape or thematic report comes from `/sector` (sector-overview), while notes and trade ideas for the morning meeting come from `/morning-note` (morning-note). Anthropic groups all five in the equity-research plugin of the anthropics/financial-services repository.